`bundler/inline` is the Bundler feature that lets a Ruby script declare its gems directly in the script file, and Bundler has shipped with Ruby since version 2.6. In an Agent Skill, this makes a script in the `scripts/` directory self-contained: it requires `bundler/inline`, then lists its gem source and gems in a `gemfile` block.

```ruby
require 'bundler/inline'

gemfile do
  source 'https://rubygems.org'
  gem 'nokogiri'
end

html = '<html><body><h1>Welcome</h1><p class="info">This is a test.</p></body></html>'
doc = Nokogiri::HTML(html)
puts doc.at_css('p.info').text
```

Saved as `scripts/extract.rb`, the file runs with one command:

```bash
ruby scripts/extract.rb
```